The Superhuman Mail plugin lets users build workflows from Claude that span three services: Gmail, Outlook and Google Calendar. Its Claude marketplace listing also says that users can manage multiple Gmail and Outlook accounts from Claude. One example request given for multiple accounts is "add maya@acme.xyz to Superhuman Mail".